A recipe site uses the Claude API to write week-long meal plans. The page shows a spinner until the whole plan is finished, then displays everything at once. The developer added an animated progress bar, but cooks still have nothing to read while it runs.

Streaming is the fit for a user-facing request like this. With a streamed response, the application receives output while Claude is writing it, so the reader can start at the first visible output instead of waiting for the last. A cook can read the first day's dinner while later days are still being generated.

The developer should stream the meal-plan request and render text as it arrives. The gain is mostly in how the wait feels, so the number to watch is the time until the cook first sees anything, with time to first text and time to finish recorded alongside it.